Every eval case about lift status fails for a ski resort's Claude-based concierge agent, although the team built a snow-report tool for exactly those questions. Scores are the same as before the tool existed, and someone proposes dropping the feature as too hard for the model.

A result that looks as if a mechanism does nothing calls for a wiring check first. When an eval score depends on a tool the agent should call, the probe in the `/claude-api hillclimb` workflow is direct: confirm that the tool actually shows up in the agent's tool list.

The team should make this one-off check before trusting any score and before round 1 of prompt tuning. Only after the snow-report tool is confirmed present does it make sense to consider the conclusion "the model can't do this."